Organization admins and billing members on Claude Platform have workspace access that is tied to their organization role. While they hold those roles, they cannot be removed from workspaces, and their workspace roles cannot be changed. One exception exists: a billing member can be upgraded to the Workspace Admin role. Any other change to their workspace access starts with changing the organization role. Workspaces are the divisions that separate projects, environments or teams within an organization.